**Older launchers counted all hook time against Claude Code's start**

Until VS Code extension v2.1.304 and TypeScript Agent SDK v0.3.304, none of the time hooks took was excluded from the limit on Claude Code's subprocess initialization. These older releases can be recognized by their timeout message, which with the default limit contained:

```text
Subprocess initialization did not complete within 60000ms — check authentication and network connectivity
```

The right response to that message is upgrading the VS Code extension or the TypeScript Agent SDK.